"We clicked the agreement button yesterday, so why is nothing unlocked?" asks the lead of a brewery group's inventory-forecasting project, which runs on Claude Models on Google Cloud (Anthropic managed).

Agreeing is only half of what Enterprise Frontier Safeguards (EFS), a beta feature, requires. Access arrives once two things are true: the organization has accepted the terms, and Anthropic holds a record that the organization doesn't process protected health information (PHI).

The record gets created in one of two ways. When the Verification Portal asks about PHI, the admin follows its prompts. When the portal never raises the subject, the admin asks the Anthropic account team to add the record.

The record has a cost: it rules out HIPAA readiness for that organization. A company with both a Business Associate Agreement and Legacy Zero Data Retention should not give this confirmation for its current organization, and uses a new organization instead.